A tutoring tool for chemistry students stores every block of a streamed reply and replays the lot on the next request. Its developer notices that some replies hold reasoning from a model that refused halfway, followed by another model's answer, and asks what to trim.

These replies come from server-side fallback on the Claude API (beta, header `server-side-fallback-2026-07-01`), where a `fallback` block shows the point at which one model handed over to the next. After a refusal partway through a stream, find the last `fallback` block. Any `thinking`, `redacted_thinking` or `connector_text` block ahead of it is left out of the assistant turn that you send back.

`connector_text` is easy to confuse with `text`. It carries the text that some responses have between tool calls, and it is dropped at this position, while `text` blocks are kept. All three block types stay when they follow the last `fallback` block.